Over 100 million documents is the processing scale that Anthropic's case study reports for one customer's automated metadata work. The task was to produce descriptive information for user-uploaded files so that people could discover relevant material more easily. Scribd, Inc., the company behind Scribd and Slideshare, reached that scale using Claude to generate the metadata.